**Picking up a job that Claude halted**

Kofi, a mobile developer, watched Claude halt a helper in Claude Code partway through migrating layout files, after noticing a wrong assumption. With the assumption corrected, Kofi wants that helper to carry on, and he expects Claude will have to launch a replacement.

No replacement is needed. The helper is a subagent, an assistant with its own context window. When Claude sends a completed subagent a message with the `SendMessage` tool, the subagent can resume in the background without a new `Agent` invocation (`Agent` is the tool that spawns subagents). This also holds for a subagent that Claude stopped with the `TaskStop` tool, once its stopped run has exited.

Kofi asks Claude to resume it. Had he stopped it himself, with `x` in `/tasks`, Claude's message would have been refused.